`response.content` in the Anthropic Python SDK can hold both `server_tool_use` blocks, which the Claude API executes, and client `tool_use` blocks, which your code answers. This comprehension builds one result per client call, and its type test passes over the server blocks:

```python
output = "Linux demo-host 6.8.0-52-generic x86_64 GNU/Linux"  # run your tool here
tool_results = [
    {"type": "tool_result", "tool_use_id": block.id, "content": output}
    for block in response.content
    if block.type == "tool_use"
]
```

Here `response` comes from `client.messages.create`, and the fixed string stands in for real tool output.